Did every investor in a Juniper Square fund get their K-1, 1042-S, NAV statement or account statement for a particular tax year or quarter? A quick search can miss things when answering that. The Juniper Square plugin for Claude includes a skill that runs the check one investor at a time and flags those misses, and its name is document-coverage-audit.